Claude can only read Microsoft 365 data until an Entra admin consents to write scopes. For Claude to send an email, handle drafts or calendar events, adjust mailbox settings, create or update OneDrive and SharePoint files, or message in Teams (channel posts and replies, chat messages, new chats), the organization needs that consent and must enable the Microsoft 365 connector's write tools. Even then, Claude acts only inside the permissions the member already holds, and Teams settings and permissions remain beyond what it can change.